**Q: Does Claude need CSS selectors to locate something like the cart button when it uses the browser use tool? I was about to pass the `find` input straight to a selector engine.**

Don't, because the input isn't a selector. In `browser_toolset_20260801` on the Claude API, the `find` member takes `query`, a natural-language description such as `"search field"` or `"add to cart button"`, plus an optional `tab_id`:

```json
{ "query": "add to cart button" }
```

Your application looks for elements that fit the description and returns at most 20 of them. Format the matches the way `read_page` (the member that returns the accessibility tree) does, with each element tagged by a reference such as `[ref_2]`.